**A retried event signed with a newer secret**

Picture an `external_key.failed` delivery that fails, a secret change a minute later, and then Anthropic's retry. That retry carries a signature from the new secret, even though the event is older than the change. A receiver still verifying with the previous secret can't validate it, because organization webhooks (Claude API, beta) retire the old secret at once, with no grace period. Be ready to update the receiver the moment you call `POST /v1/organizations/webhooks/{webhook_endpoint_id}/regenerate_signing_secret`, the Admin API request that replaces an endpoint's signing secret.